**Why a typed command ran unsandboxed under strict sandbox mode**

Turning on strict sandbox mode in Claude Code (`sandbox.allowUnsandboxedCommands: false`) left one path outside the sandbox as of version 2.1.260, released September 3, 2026. Commands that a person entered by hand were treated the same as typing in a personal terminal, so the sandbox did not wrap them. That path was bash mode, the prompt that starts with `!`.